**`not_captured`, `cmek_key_revoked` and the 503**

`not_captured` is the reason on a `content_unavailable` message when no content is available for a turn in a Compliance API local session transcript (Claude Enterprise). It does not prove that nothing was stored: content, and individual turns, withheld under Anthropic's data-handling policies report this same reason. An unusable customer-managed key is the one exception and causes 503 Service Unavailable. For that reason `cmek_key_revoked`, reserved for content under an unavailable customer-managed key, is not currently returned, though clients should handle it for forward compatibility.